**Claude Code keys that must come from MDM or a system file**

Some Claude Code settings are accepted only from OS-level policy sources, so they aren't honored when placed in server-managed settings from the claude.ai console. They need to reach the device through MDM or a system `managed-settings.json` file. Two keys of this kind are `wslInheritsWindowsSettings` and `policyHelper`. For the second, correct deployment isn't sufficient by itself, because the helper runs only if precedence inside the managed tier picks the source that delivers it.